# Decision guide: which control governs a Claude Tag request?

Domain entries are the allow and block rules in a Claude Tag Bundle, managed with the Claude Tag API, a beta for Claude Enterprise organizations only. They affect a request only when it travels through Agent Proxy, so check the kind of traffic before writing one.

For an environment that Anthropic hosts, these requests are neither allowed nor blocked by domain entries:

| You want to control | Use |
| --- | --- |
| Pages opened by Claude's fetch tool | The environment's network access setting |
| Plain HTTP and some package installs | The environment's network access setting |
| GitHub API calls and Git operations on GitHub | The repositories that Claude can use |
| Web search | No network setting applies, as it runs on Anthropic's servers |

**Stopping Claude from pushing to a GitHub repository.** A block entry won't do it. Change the set of repositories that Claude can use.

**Keeping Claude away from a host, fetch tool included.** Add the block entry, and also choose an environment that doesn't allow the host. Without the second step, the fetch tool and plain HTTP requests can still get there.

**Choosing between a full and a partial block.** Prefer the whole host when you can. Covering only selected methods or paths leaves open the chance that the service offers the same action by another route. It also causes Agent Proxy to decrypt requests to the remainder of the host, which makes some tools fail.

**Running your own environment.** In a self-hosted environment, entries take effect only if its sessions route their requests through an Agent Proxy. If they don't, the Bundle's entries have no effect on that traffic.